**A leftover balance on a swaps clearing account**

After month-end, a swaps or trade clearing account in TRES Finance may still carry a non-zero residual. A user might also want to apply ASC 845 across a set of swap transactions, or might simply say "swap repricing", "equal value exchange", "counterparty fiat value", "clearing account net to zero" or "setBatchUseCounterpartyFiatValue". All of these are intended triggers for the same Claude Code skill in the TRES Finance plugin, the tres-asc845-swap-reprice-skill.